`.claude/.ralph-loop.local.md` is the state file that the `/ralph-loop` command creates, according to the help command of the Ralph Loop plugin for Claude Code. After the file is created, Claude works on the task, and the plugin's stop hook intercepts each exit attempt and feeds back the same prompt. The loop continues until the completion promise, a phrase that signals the task is done, is detected or the maximum number of iterations is reached.